The company that supplied your Anthropic organization ID takes the place of the Claude Console and of Anthropic while you set up an Enterprise Frontier Safeguards (EFS) S3 bucket with Terraform. It has your user profile ID, registers the bucket and presses "Test setup". Your part is to send it your AWS account ID, bucket name and AWS region ahead of the apply, set `bucket_name` to that same name, and tell it once you have applied. If the company applies the file itself for one of its customers, it passes that customer's `user_profile_id` in the same way.